**Quick one. Self-hosted Claude Managed Agents, Amazon Bedrock. Do I have to register each new model in the settings file before agents can name it?**

Usually not. With `inference.provider` set to `bedrock`, the server reads Amazon Bedrock's model list and finds a model there even when the model is newer than the server's release. The default provider, `anthropic`, works the same way with the Claude API's model list. Your agents name the model by its Claude API ID, and the server translates it.

The exception is when the server hasn't found the model. Saving the agent then fails with `model is not supported`, and you should check whether the server can read the list and whether Bedrock lists the model under another ID.